**Q: PHP, Claude tool runner. Final text only. Snippet?**

Call `runUntilDone()` on the runner. In the Claude PHP SDK the tool runner is a beta helper that executes tools when Claude asks for them, and this method returns Claude's last message. Loop over that message's `content` and echo the blocks whose `type` is `'text'`. The variables `$getWeather` and `$calculateSum` stand for `BetaRunnableTool` objects that you defined earlier:

```php
$client = new Client();
$runner = $client->beta->messages->toolRunner(
    maxTokens: 1024,
    messages: [['role' => 'user', 'content' => 'Weather in Paris, plus 15 + 27?']],
    model: Model::CLAUDE_OPUS_5_6,
    tools: [$getWeather, $calculateSum],
);

$finalMessage = $runner->runUntilDone();
foreach ($finalMessage->content as $block) {
    if ($block->type === 'text') {
        echo $block->text, "\n";
    }
}
```